**Can Claude fill in a web form for me, and whose browser does it use?**

Yes. Claude can open sites, read pages, click and fill in forms, and it has two ways to do so. One is the browser built into Claude Desktop. The other is your own Chrome browser, which Claude uses through Claude in Chrome. If you rely on the built-in browser, keep Claude Desktop running, because Claude reaches it only while the app is open. The same requirement applies to your local files and to computer use, the feature that lets Claude click and type in apps on your screen.